Priya runs procurement at a logistics company that already has a spending commitment with Anthropic. Three departments have each asked her for a different AI tool built on Claude, and she is wondering whether the commitment her company has already made can cover any of those purchases.

The Claude Marketplace is meant for this kind of request. It features Claude-powered tools for enterprise customers, and it lets an organization put some of its existing Anthropic commitment toward solutions sold by Anthropic's customers, meaning other companies that build on Claude. Anthropic gives two purposes for this arrangement: simplifying procurement and consolidating AI spend. Priya should note that it is "some" of the commitment that can be used this way. To start as a buyer, she can use the "Request to buy" link on the Claude Marketplace partner page at claude.com.